Operations staff at a ski resort see "waiting" beside two of their agent's actions on lift-status files. One waits because the team demanded approval for that tool; the other waits because the server could not decide. The developer's single status column shows both alike.

A second column solves this, since Claude Managed Agents tool-use events answer two separate questions. The top-level `evaluated_permission` says what the permission check concluded. The `evaluation` object's `type` names the policy that produced that conclusion, such as `always_allow`, `always_ask` or `auto`. These event fragments share an outcome and differ in policy:

```json
{ "evaluated_permission": "ask", "evaluation": { "type": "always_ask" } }
{ "evaluated_permission": "ask", "evaluation": { "type": "auto", "evaluated_permission": { "type": "ask", "reason_code": "indeterminate" } } }
```

Most events include `evaluation`, but some do not, so the policy column has to accept an empty value.